# The Discord Channel Plugin for Claude Code

Anthropic's `claude-plugins-official` repository holds several channel plugins, namely Discord, fakechat, iMessage and Telegram. The Discord plugin links a Discord bot to Claude Code by way of an MCP server. Whenever the bot receives a message, the server passes it along to Claude, and it also supplies tools with which Claude can reply to messages, react to them and edit them.

The server runs on Bun, so Bun is a prerequisite. It can be installed with:

```sh
curl -fsSL https://bun.sh/install | bash
```

Installation of the plugin itself happens inside a Claude Code session, which is started by running `claude`. The command is:

```
/plugin install discord@claude-plugins-official
```

Installing is not enough to bring the bot online. The MCP server won't connect unless Claude Code is launched with the channel flag, so the user exits the session and opens a new one:

```sh
claude --channels plugin:discord@claude-plugins-official
```

The assistant has five tools to work with. `reply` sends to a channel, `react` adds an emoji reaction, `edit_message` changes a message that the bot sent earlier, `fetch_messages` pulls a channel's recent history, and `download_attachment` retrieves the files attached to a message.

One behavior needs no tool call. An inbound message automatically triggers Discord's typing indicator, so the person on Discord sees "botname is typing…" while the assistant works on its response.